**Q: Pointing EFS at our own S3 bucket only changes where data sits, right? Nothing else moves?**

It changes more than the location. Using customer-owned storage for Enterprise Frontier Safeguards (EFS, in beta on Claude Platform on AWS) brings two side effects. First, it can permanently turn on Access Transparency, the feature that records Anthropic personnel access to the data it covers. Second, it needs Anthropic Human Review to be off. With that review off, people at your own organization have to review Safety Cases, so name those reviewers as part of your plan. Customer-owned storage isn't optional for EFS, which means both effects apply to your planning.